**Bucket permissions for the server's workload identity**

The server's workload identity must be granted access to the file store bucket when self-hosted Claude Managed Agents runs on Kubernetes with the Files API (preview). What to grant varies by provider:

| Storage | Access |
|---|---|
| Amazon S3 | Get, put, delete, and list objects; abort multipart uploads |
| Google Cloud Storage | Storage Object User role |
| Azure Blob Storage | Storage Blob Data Contributor role |